Yesterday's saved conversation returns a 400 error today, and the only thing that changed was a tool description. On Claude Fable 5.2, a possible cause is that the request no longer passes the prefix check, which can happen once `tools`, `system`, or a prior message differs in a resumed conversation. Apply revised tool descriptions, added system prompt text, and deletions from the system prompt or from agents' notes and rules to new conversations, and leave stored ones as they were.